On the live activity feed of a bookkeeping assistant, a developer notices a thread his code never requested. It appears partway through a turn and then ends. He wants to label it properly and pick out the message it sends.

His agent on Claude Managed Agents (beta) has an advisor enabled, a model that the primary thread consults mid-turn. The platform spawns a thread named `anthropic.advisor` for every consultation, and that thread terminates itself when it is done, so he has nothing to clean up. The advice reaches the primary thread as an `agent.thread_message_received` event.

The name sits in a different field depending on the event. On lifecycle events such as `session.thread_created` and `session.thread_status_running`, he matches `agent_name` against `anthropic.advisor`. On the delivery event he matches `from_agent_name`. Those two checks let the feed separate consultations from subagent activity.